One minute of run time decides the next delay when you restart runners yourself in a Claude Code self-hosted environment (public beta on Team and Enterprise plans). A run shorter than that doubles the wait, giving 5, 10, 20 seconds and so on until it is capped at five minutes. A run of a minute or longer resets the wait to its initial five seconds. This schedule is the one to implement in a shell loop or a supervisor of your own.